**I uploaded a PDF to the Claude Files API with a one-day expiry, and now the project will run for a month. I figured I'd just extend it from Go. How?**

You can't extend it. The expiry of a Files API file is chosen at upload, through the `ExpiresInSeconds` field of `anthropic.FileUploadParams` in the Anthropic Go SDK, and it can't be changed later.

That makes the value you pass to `client.Files.Upload` the one that counts, so decide how long you need the file before uploading. `ExpiresInSeconds` accepts a whole number of seconds from 3,600 (1 hour) to 7,776,000 (90 days), counted from the upload. These calls use `client.Files` with no beta header on Go SDK 1.65.0 or later.